Calendly has a listing in the Claude marketplace, at claude.com/marketplace/plugins/calendly, with the short description "Manage scheduling and access meeting recaps." The page offers an "Add to Claude" option. Once Calendly is added, according to the listing, a user can handle Calendly scheduling and meetings from within Claude, including booking meetings and finding the recaps of meetings.